For software projects driven by pull requests (PRs), the Project Artifact plugin automatically puts the pull requests in sequence so that their dependency order is visible on the project status page. It also pulls three kinds of live information through the `gh` CLI: the status of PRs, the results of CI checks, and review threads that remain unresolved.